A pub-quiz generator built on Claude Opus 4.6 offers a "recent events" round. The developer needs a rule for which months the model can cover from memory and which need facts pasted into the prompt, and he has come across two different dates.

Claude Opus 4.6 has both a reliable knowledge cutoff and a training data cutoff. The reliable knowledge cutoff is May 2025; it marks the date through which the model's knowledge is most extensive and reliable. The training data cutoff is later, August 2025.

For his rule, May 2025 is the date to use, since quiz answers have to be dependable. Questions about events after that month should be built from material that he supplies in the request. If later built-in knowledge matters, Claude Opus 5.6 has a reliable knowledge cutoff of October 2026.